**My plan is to run `setup init` again each quarter so the MCP tunnel gets a fresh server certificate. Is that the intended route?**

A narrower command exists for that job: `setup renew-cert`. In MCP tunnels on Claude Platform (research preview), it issues a new server certificate signed by the CA already stored in the output destination, and it makes no API calls.

```bash
docker compose run --rm setup renew-cert
```

`setup init` is the full provisioning command. It attaches to or creates a tunnel, generates a CA and a server certificate, registers the CA, and retrieves the tunnel token. When the server certificate is the only thing that needs replacing, `renew-cert` covers it. Outside a Kubernetes pod, the command needs `--output` set.